**Q:** Zoom Video SDK for Web: `detachVideo()` always hands back one element, so calling `.remove()` on the result is enough. Correct?

**A:** Not always. `await stream.detachVideo(userId)` can return either a single element or an array of elements, so cleanup code has to handle both shapes. The video-rendering guide in the partner-built Zoom plugin for Claude tests the result with `Array.isArray(elements)`. If the result is an array, it calls `.remove()` on each item, and otherwise it calls `.remove()` on the single element:

```javascript
const elements = await stream.detachVideo(userId);

if (Array.isArray(elements)) {
  elements.forEach(el => el.remove());
} else {
  elements.remove();
}
```